An Entra extension attribute is capped at 256 characters, and Anthropic's Entra app carries only eight Claude Office add-in keys as such attributes. A policy with more than one allow/deny statement soon exceeds that length, and the policy key is not one of the eight in any case. So `access_policies` has two proper homes: the add-in manifest, or the bootstrap endpoint that the organization hosts to supply per-user settings.